Web search, the Claude capability for searching the web and reading linked pages, is on by default for new Claude Enterprise organizations. Anthropic stated this in its changelog entry dated December 16, 2026. The same entry names the organizations that aren't affected: those with HIPAA or CMEK, and those on K-12 programs.